**Q: Our MCP server lives at `https://kb.example.corp:8443/mcp`. Can I paste that whole URL in as a route called `Knowledge_Base` for our Claude Enterprise MCP tunnel on Docker Compose?**

No, both the name and the URL need changes. A route tells the tunnel's proxy (`mcp-proxy`) where an internal server is. Its name may contain only lowercase letters, digits, and hyphens, so use `knowledge-base`. The internal URL must have the form `scheme://host:port` with no path, so drop `/mcp`:

```yaml
routes:
  knowledge-base: https://kb.example.corp:8443
```

Because this URL starts with `https://`, you also need one of two proxy settings: `include_system_cas` or a mounted `ca_file`. The tunnel stack requires at least one route, so this single entry meets the minimum.